Data tables in a discounted cash flow (DCF) workbook, meaning the historical vs projected financials matrix and the Bear | Base | Bull | Selected scenario assumption tables, are framed with 0.5pt thin lines. Sub-sections are divided by 1pt medium lines, one separating Company Details from Historical Performance and others separating Growth Assumptions, EBIT Margin and FCF (free cash flow) Parameters. This is how Anthropic's dcf-model skill, found in its financial-services repository, tells Claude to use its two lighter border weights.